Two screens in a museum's visitor app need answers that point back to catalog entries. On the exhibit screen, the app already knows which entries are relevant before the visitor asks anything. On the open chat screen, the right entries depend on the question.

Search result content blocks (`search_result`) in the Claude Messages API cover both screens, because they have two routes into a conversation. These blocks hold your own text with a source and title that Claude can cite.

For the open chat, a custom tool looks up entries at runtime and returns the blocks as its result. That is the pattern for dynamic RAG (Retrieval-Augmented Generation). For the exhibit screen, the app puts the blocks straight into the user message as top-level content, the route suited to pre-fetched or cached material. With citations enabled, Claude cites the entries automatically on either route.